Anthropic's GDPval measurement was a 210-task run of the benchmark's released gold set, with one attempt per task, on August 2, 2026. OpenAI published GDPval in 2025 under the title "GDPval: Evaluating AI Model Performance on Real-World Economically Valuable Tasks." It scores knowledge-work deliverables against task rubrics. In Anthropic's run, which supports its cost and quality figures for Claude Platform, a Claude model served as the grader, so absolute scores may differ from published results.